**Detecting truncated advice in client code**

A client can tell that advice was cut short whether the result is plaintext (`advisor_result`) or encrypted (`advisor_redacted_result`), and regardless of which advisor model produced it. Knowing this, you can either increase the limit or let the executor model continue on incomplete guidance. Look in the `content` of the `advisor_tool_result` block for this field:

```json
"stop_reason": "max_tokens"
```

Claude Platform's beta advisor tool (`advisor_20260301`, Messages API) emits this signal only if its definition includes `max_tokens`.